A legal technologist is adapting a plugin for colleagues who work in Cowork and Claude Desktop. His habit is to pull in a charting library from the web, and he asks whether the visual summaries can be built that way.

They cannot, according to the dashboard template in Anthropic's claude-for-legal repository. For Cowork and Claude Desktop, a dashboard is an HTML artifact that is self-contained, a single file, with inline CSS. The template allows no external dependencies, no CDN and no npm.

It also says how to build the pieces. Tables are HTML `<table>` elements with `data-sort` attributes and a small inline JavaScript sorter. Charts are inline SVG, or Unicode block characters for bar charts. JavaScript stays minimal and does sorting and filtering, nothing else. The template notes elsewhere that a dashboard that breaks offline is a dashboard that breaks.